**Q: I want Claude to write a script that calls my tools in a loop instead of going back and forth with me for each call. Can any Claude model do that, and which API do I use?**

The feature you're describing is programmatic tool calling: Claude writes code that invokes your tools from inside the code execution container, which cuts model round trips in multi-tool workflows. Only select models support it, so check your model before building on it. Supported examples include Claude Opus 5.6, Claude Sonnet 5.6, Claude Fable 5.2 and Claude Haiku 5.5.

You reach it through the Messages API. The request must include the code execution tool at version `code_execution_20260120` or later.